**Q: The customer's bucket is ready, but their key won't be until next week. Are we stuck waiting to start the Enterprise Frontier Safeguards setup on their linked workspace?**

You can attach the bucket now. When you turn on Enterprise Frontier Safeguards (EFS) in a workspace already linked to a customer, the key can be attached either in the Admin API request that attaches the bucket or in a later request.

The catch is the gap between the two. Because this customer uses a key, send no request through the linked workspace until the key is attached, and that includes test requests. In your case the workspace stays idle until next week. If the key were ready today, you could put bucket and key in one request.